**Design note: return types for an inventory module over the Anthropic Python SDK's beta organization API**

Our inventory module wraps `list` calls under `client.beta.organization`, so its annotations must match the page objects that the SDK returns. Two generic page types appear. `SyncPage` is what the `api_keys` and `invites` resources return. `SyncPageCursor` covers external keys, federation issuers, federation rules, federation rule workspaces, service accounts and, outside the organization tree, compliance review notices. One shared annotation would be wrong for one of those groups.

The first version wraps three resources from the `SyncPageCursor` group.

External keys are listed with `external_keys.list(**params)`, a GET on /v1/organizations/external_keys that returns `SyncPageCursor[BetaExternalKey]`. The calls `create(**params)`, `retrieve(external_key_id)` and `update(external_key_id, **params)` each return a plain `BetaExternalKey`.

Federation issuers live at /v1/organizations/federation_issuers. There, `federation.issuers.list(**params)` yields `SyncPageCursor[BetaFederationIssuer]`, and `create` (POST), `retrieve` (GET) and `update` (POST) yield `BetaFederationIssuer`.

Workspaces of a federation rule are scoped to one rule, so their wrapper needs the rule's ID. `federation.rules.workspaces.list(federation_rule_id, **params)` makes a GET to /v1/organizations/federation_rules/{federation_rule_id}/workspaces. Its write counterpart, `add(federation_rule_id, **params)`, posts to that path and returns a single `BetaFederationRuleWorkspace`.

```python
def inventory(client, federation_rule_id):
    org = client.beta.organization
    return {
        # SyncPageCursor[BetaExternalKey]
        "external_keys": org.external_keys.list(),
        # SyncPageCursor[BetaFederationIssuer]
        "issuers": org.federation.issuers.list(),
        # SyncPageCursor[BetaFederationRuleWorkspace]
        "rule_workspaces": org.federation.rules.workspaces.list(federation_rule_id),
    }
```